Instructions in Claude Cowork are standing rules that a user writes to describe how Claude should work. They can cover tone, formatting, which sources to check first and which conventions to follow. A user sets them at two levels: Instructions for Claude, which apply to every task, and Project instructions, which apply only inside one Project. An organization may add a third level, Organization instructions, which an owner can set on Team and Enterprise plans.